**RingCentral Phone for Claude: An Overview**

RingCentral Phone is one of the entries in the plugins section of the Claude marketplace, found at claude.com/marketplace/plugins/ringcentral-phone. Its tagline is "Calls, SMS, and voicemail", and its purpose is to help a person manage their own RingCentral communications directly from Claude.

The listing describes six kinds of activity that a user can carry out without jumping between tools. A user can catch up on missed calls and search SMS conversations. Voicemail and message details can be reviewed, and call recordings or AI notes can be checked. The plugin also supports looking up contacts and seeing user presence.

Scope is defined around one person. RingCentral Phone is designed for individual users who want a faster way to stay on top of day-to-day communications. Its focus is personal communication workflows, and the listing names three areas that fall outside that focus: account administration, provisioning, and team-wide system management. Someone reviewing their own missed calls or voicemail is doing the work the plugin is built for, while someone managing a phone system for a whole team is not.

RingCentral Phone is a beta. The listing presents it as an early step toward bringing RingCentral communications into the AI tools people use every day, and it says that the experience will continue to improve with feedback.